**`export-addin-data.sh` and `export-addin-data.ps1`**

`scripts/export-addin-data.sh` (macOS) and `scripts/export-addin-data.ps1` (Windows) are the scripts in Anthropic's `claude-for-msft-365-install` plugin that copy a user's Claude Office add-in data. Both are read only. They read Office's storage, write only to the folder you name, and never modify, move or delete anything in Office. Run with no arguments, each one just prints what it found.

```bash
./scripts/export-addin-data.sh                      # macOS: list
```
```powershell
.\scripts\export-addin-data.ps1                     # Windows: list
```